An accounts manager notices that some crypto entries never reached the company's accounting system, and she suspects others will fail on the next push from TRES Finance.

For problems syncing to an ERP (enterprise resource planning system), the tres-report-advisor skill in the TRES Finance plugin for Claude Code recommends two reports, one for each side of the sync. ERP Pre-Sync (`PRE_SYNC_JOURNAL`) previews journal entries before they are sent, so it is where misconfigured transactions can be found ahead of the sync. ERP Post-Sync (`POST_SYNC_JOURNAL`) is the audit trail of synced entries. It verifies what was actually sent to the ERP and is where to check for failed syncs.

For the entries already missing, she uses ERP Post-Sync. Before the next push, she uses ERP Pre-Sync.